**Q: `claude_artifact_type_default_updated` has both `claude_artifact_id` and `type_claude_artifact_id`. Which is which?**

This Compliance API activity, returned by `GET /v1/compliance/activities`, records an organization setting or clearing its default artifact for an artifact type. The first field, `claude_artifact_id`, is the tagged ID of the default itself: the artifact that was made the default, or, when the default was cleared, the artifact that had been the default until then. The second, `type_claude_artifact_id`, is the tagged ID of the published artifact that defines the template whose default changed. For a default design system, the design-system template goes in `type_claude_artifact_id` and the chosen design system goes in `claude_artifact_id`.